**Question: Repo is on Manual. I want one PR re-reviewed each time I push. How?**

Comment this on the pull request:

```
@claude review always
```

In Claude Code Review, that comment subscribes this one pull request to a review on each push. It's handy in a repository whose **Review runs** setting is **Manual (@claude review)**, where reviews otherwise run on request.

The subscription is only for a pull request that isn't a draft or from a fork. For those, request a review with plain `@claude review`, which needs write access to the repository. Your organization is billed for reviews that developers request.